`maxEffortLevel` is a cap in Claude Code settings that is read from every admin source: remote settings, MDM or OS-level policies, and managed settings files. The lowest cap among them applies, regardless of which source ranks highest. If a developer sets a lower cap in their own settings or with `--settings`, Claude Code applies that one. No source can raise the cap. This handling requires Claude Code v2.1.267 or later.